**Do I export anything after logging in with `ant`?**

*I just ran the login command on my machine and it went fine. Now I want to try Terraform against the Claude API. Is there some variable I have to set so that the Anthropic provider sees my login?*

There is nothing to set. Every `ant auth login` makes its profile the active one, and the Anthropic Terraform provider finds the active profile by itself:

```bash
ant auth login
terraform apply
```

Keep two things in mind. Logging in again under another profile name makes that newer profile the active one. Also, a variable earlier in the credential lookup order, such as `ANTHROPIC_API_KEY`, wins over a login, so unset it if your shell exports it.